**Q: PyCharm user here. If I grab the Claude Code plugin, is that everything I need?**

Not quite: the JetBrains plugin requires the Claude Code CLI, the command-line version of Claude Code, which you install separately. For the plugin itself, install Claude Code from the JetBrains Marketplace and restart your IDE.

The plugin works in IntelliJ IDEA, PyCharm, WebStorm, and other JetBrains IDEs, and it provides interactive diff viewing and selection context sharing. For the CLI, the recommended native install on macOS, Linux, and WSL is:

```bash
curl -fsSL https://claude.ai/install.sh | bash
```

Windows PowerShell and CMD have their own install commands. Claude Code in JetBrains works with a Claude subscription, an Anthropic Console account, or third-party providers.